The callback in Claude Platform OAuth (beta) is the browser redirect to your `redirect_uri` after approval, and it delivers three query parameters:

- `code`: the authorization code, exchanged at `https://auth.claude.com/v1/oauth/token`.
- `state`: an echo of the value from your authorization request, which you compare with the original.
- `iss`: the issuer, which has to be present and has to equal `https://identity.anthropic.com/users`.

The issuer's host is not `auth.claude.com`, where the OAuth endpoints live.